**An agent built on the runner dies on one broken call**

One unparseable tool argument can end an otherwise healthy agent run if nothing catches the error. With unbuffered input (`eager_input_streaming`), the Claude API passes such JSON along unchecked. The remedy is to catch that specific error and send the request again, since no `tool_use_id` was obtained and Claude cannot be answered with an error result. In the Python and TypeScript SDKs, the handler surrounds the loop that iterates the beta tool runner, which is where the error is surfaced.